The list operation of the beta Safety Cases API doubles as its access test on Claude Platform, Claude Platform on AWS, and Claude Models on Google Cloud (Anthropic managed). A 200 response shows that the caller can list Safety Cases, whether or not any come back. Every request to the API must carry the `anthropic-version` header. With the Python SDK and a Console Admin API key on Claude Platform, the call looks like this:

```python
import os
import anthropic

client = anthropic.Anthropic(api_key=os.environ["ANTHROPIC_ADMIN_KEY"])

cases = client.beta.compliance.review.cases.list(
    order_by="updated_at",
    order="asc",
    limit=100,
)

for case in cases:
    print(case.id, case.status.type, case.updated_at)
```